# Prompt review: three requests to Claude in Excel

A colleague new to Claude in Excel drafted some messages for an unfamiliar multi-sheet workbook. Here are the reviewer's comments.

**Draft 1: "What is this file?"**
Ask for contents and connections together. A better opener for any inherited spreadsheet is:

```
Walk me through this model. What's on each tab and how does everything tie together?
```

**Draft 2: "Add something to show testing progress."**
Claude in Excel builds columns and formatting from a description, including status indicators, legends and new calculations, so describe the result you want. State the symbols and where the key belongs. For a per-contract testing column, ask for ✓ on tested contracts, IP on those in progress and NP on those not yet started, and request a legend at the bottom.

**Draft 3: a long message spelling out how earlier months' entries were allocated, so the new month matches.**
Claude in Excel learns patterns from data already in the workbook and applies them consistently to what it adds. In the Claude Academy tutorial on an ASC 606 revenue model, it studied the July and August journal entries, identified a revenue split of 80% Platform / 12% Support / 8% Services, and built the September entries on the same split. Those figures belong to that workbook, and the pattern in another file comes from its own data.

**A question from the colleague: "My file isn't a revenue model. Does this still apply?"**
Yes. The same approach works on budgets, forecasts, audit workpapers and any other multi-sheet model where the goal is to grasp the structure, find problems or extend existing work.